**Frozen seating chart after a redeploy**

A wedding-planning service redeployed its Go backend mid-afternoon. One couple's Claude Managed Agents session has not moved since, although the new process reconnected. The reconnect code lists past events with `ListAutoPaging`, but only to collect IDs to skip.

Just before the redeploy, the agent had made a tool call that paused for a decision: its evaluated permission was `ask`. That event now sits in the history with no confirmation and no result, and it still needs an answer. Reply exactly as in the live loop:

```go
_, err := client.Beta.Sessions.Events.Send(ctx, session.ID, anthropic.BetaSessionEventSendParams{
    Events: []anthropic.BetaManagedAgentsEventParamsUnion{{
        OfUserToolConfirmation: &anthropic.BetaManagedAgentsUserToolConfirmationEventParams{
            ToolUseID: pausedEventID, // ID of the ask event
            Result:    anthropic.BetaManagedAgentsUserToolConfirmationEventParamsResultAllow,
        },
    }},
})
```

Ask a person or apply your own rule to decide. When unattended, send `anthropic.BetaManagedAgentsUserToolConfirmationEventParamsResultDeny`.